**Lab notebook: first end-to-end run of connector sign-up on a test server**

*Goal:* confirm that a new user can sign up with Claude (a beta service) while connecting our recipe app's connector.

**Setup.** Changes were deployed to the test server first. I opened a browser that wasn't logged in to our product. My usual Claude account was unsuitable because its email address already had an account on the test server, so I used a second one with no account there and confirmed that it was on the test app's **Test users** list.

**Starting the flow.** Signed in as that Claude account, I added the test server to Claude as a custom connector and connected it. The test calls for adding `idp_hint=claude` by hand. This is the parameter that asks our server to sign the person in with Claude and skip the login form. Our authorization endpoint redirects at once, so I copied its URL from the browser's network panel, appended the parameter, and loaded it again:

```text
https://auth.example.com/authorize?response_type=code&client_id=CLAUDE_CLIENT_ID&...&idp_hint=claude
```

`CLAUDE_CLIENT_ID` stands for the client ID that our server uses for Claude.

**Observed, in the expected order:**

1. Our optional **Continue with Claude** page, where I clicked its button.
2. Sign-in with the test Claude account.
3. Claude's approval page, where I approved the request.
4. Our sign-up steps. The privacy policy and terms appeared before the account was created, which is something the test must check.
5. Our permission screen, where I allowed access.
6. Back in Claude, with the connector connected.

**Cleanup.** I removed the custom connector from the test account.